**Q: Last sprint I added the Bedrock artifact next to `anthropic-java`. Now I want my own HTTP transport. Same pattern, just add another line to Gradle?**

Not the same pattern. In the Anthropic Java SDK, a cloud platform is an addition, while a completely custom HTTP client is a swap.

For a platform such as Amazon Bedrock, the base dependency stays and the platform artifact sits beside it at the same version:

```kotlin
implementation("com.anthropic:anthropic-java:3.27.0")
implementation("com.anthropic:anthropic-java-bedrock:3.27.0")
```

For a completely custom HTTP client, `anthropic-java` is replaced by `anthropic-java-core`, the artifact that holds the core SDK logic and does not depend on OkHttp:

```kotlin
implementation("com.anthropic:anthropic-java-core:3.27.0")
```

After that swap, you write a class implementing the `HttpClient` interface and construct `AnthropicClientImpl` or `AnthropicClientAsyncImpl` with it.